**I set `limit=10` when listing org members and got far more than ten. Bug?**

*Python SDK, Claude Admin API. I assumed `limit` capped the results.*

That is the intended behavior. On `client.beta.organization.users.list`, the Python SDK returns an iterator that requests further pages by itself as you loop. The `limit` argument therefore controls how many members arrive per page, and the loop continues through the whole membership.

```python
for user in client.beta.organization.users.list(limit=10):
    print(f"{user.id}: {user.email} ({user.role})")
```

Each `user` object carries an `id`, an `email` and a `role`. If you only want ten members, break out of the loop after the tenth. The `ant` CLI differs here: on its member list, `ant beta:organization:users list --limit 10` does cap the results.